**Where in the Console form do I ask for a bigger monthly spend cap?**

*We're on the Scale tier of Claude Models on Google Cloud (Anthropic managed) and expect to reach the cap soon. I found the Request higher limits form, but it seems to be about tokens.*

That form is the right one, both for raising the cap and for restoring access before the next month if usage has already paused. Write that you need a higher monthly spend cap in the field **What are you building, and why do you need higher limits?**, and complete the other fields too.

Some organizations can't use the form: those with HIPAA readiness enabled, a zero data retention (ZDR) arrangement, or customer-managed encryption keys (CMEK) turned on. They contact their Anthropic account representative or sales instead.